**`/output-style` in the Claude Code CLI**

`/output-style <style>` activates an output style, a saved set of instructions that changes Claude's role, tone, and output format. The style's name is the argument:

```text
/output-style concise
```

The command requires Claude Code v2.1.269 or later. The CLI offers a second route as well: run `/config` and select a style there.